**Decision guide: integrations for sensitive data shared with Claude**

Data loss prevention (DLP) tools find or stop sensitive information that leaves approved boundaries. Five Claude Compliance API integrations address this from different positions. One constraint comes first: the Compliance API provides conversation content (chats, uploaded files, and projects) for Claude Enterprise, but it does not provide prompts or model responses for the Claude Platform.

- **You want employee-shared data classified.** Cyberhaven applies its data classification engine to chats, files, and projects, showing security teams what data employees share with Claude.
- **You want classification paired with risk scores.** Cyera connects to Claude Enterprise and covers conversations, files, and user activity. Each interaction goes through OmniDLP and is enriched with Cyera's 95%-precision data classification and risk scoring. Deployment takes minutes, and you start by contacting your Cyera sales rep.
- **You want a record that reaches backward.** Concentric AI Semantic DLP captures every prompt, response, and attachment, including historical activity across Claude's browser and desktop apps. The product also shows which AI tools employees use, including shadow AI.
- **You want exposure findings together with usage analytics.** Check Point's Workforce AI Security analyzes content across chats and uploaded files and flags PII, credentials, and regulated data. It also gives audit-grade visibility across surfaces and organization-level MCP servers, with analytics per user and per surface.
- **You want protection at the device.** Bold Security works in real time directly on the endpoint to keep users or AI agents from misusing sensitive data.